**Q: I've been treating daily cost numbers for our Claude Enterprise org as final as soon as they show up. Any problem using them in a week-over-week comparison?**

Be careful with the newest ones. In the Usage and Cost Analytics API, cost for recent days can still change, and the last day of your range might be only partly reported.

To drop that day, move both `starting_at` and `ending_at` 1 day earlier. A window of June 9 to June 23 becomes, in Python:

```python
client = anthropic.Anthropic()

cost_rows = client.beta.organization.analytics.cost.list(
    starting_at="2026-06-08T00:00:00Z",
    ending_at="2026-06-22T00:00:00Z",
    time_bucket_width="1d",
    actor_types=["user_actor"],
    group_by=["actor"],
    limit=1000,
)
```

Shifting both dates keeps the range at two weeks, so you still compare 7 days against 7.